Provisional mode in the vendor-agreement-review skill (commercial-legal plugin, anthropics/claude-for-legal) starts when a user without a configured profile says "provisional." Claude is instructed to run the review normally on four generic defaults: middle risk appetite, lawyer role, US jurisdiction and no playbook. The reviewer note and every finding block get the tag `[PROVISIONAL]`. At the end, Claude appends a note that begins "That was a generic run against default assumptions" and recommends running `/commercial-legal:cold-start-interview`.